While assembling tool connections for a new project, Kwame pasted a server entry from a colleague's notes into his MCP config, the configuration that lists the MCP servers Claude Code connects to. Claude Code now warns that the entry `declares type "claudeai-proxy", which only claude.ai connectors use`. He wonders which field he needs to correct to make it work.

The problem is the entry's type. The MCP server type `claudeai-proxy` is used only by claude.ai connectors, so it doesn't belong in an entry in his own config. The fix that Claude Code's warning calls for is removal: Kwame finds the entry that declares `claudeai-proxy` and deletes it from his MCP config, leaving his other server entries as they are.